During an e-sports tournament, a Java overlay server asks Claude for between-round recaps while it keeps updating the scoreboard. The developer wrapped a blocking loop in hand-made threads so that recap text can trickle in without stalling score updates.

The Anthropic Java SDK has an asynchronous form of streaming for this. `client.async().messages().createStreaming(params)` returns a `com.anthropic.core.http.AsyncStreamResponse`, and the application consumes it by calling `subscribe()`. The simplest argument is a lambda that receives each chunk:

```java
client.async().messages().createStreaming(params).subscribe(chunk -> {
    IO.println(chunk);
});
```

Two other forms cover more specific needs. Passing an `AsyncStreamResponse.Handler`, with `onNext` and `onComplete` methods, handles errors and the end of the stream. Passing an `Executor` after the lambda chooses where the handler runs:

```java
Executor executor = Executors.newFixedThreadPool(4);
client.async().messages().createStreaming(params).subscribe(
    chunk -> IO.println(chunk), executor
);
```